Where an instruction sits can change how much time it saves. When Anthropic tested text asking Claude Opus 5.6 to speed up its slow commands, the version placed in the system prompt helped by about 8 percent. The version sent during the conversation, after a command ran long, cut average time by about 15 percent at similar quality, at the price of a slight rise in cost. That second placement is the recommended one: the slow-command reminder sent as a system message.